Only a few customers of an outdoor-gear store's chat assistant ever ask about returns, so the developer holds the returns function back. Once someone mentions a refund, the code puts it at the front of the function list sent to the Claude API. From that turn, the prompt cache stops hitting.

A tool prepended to the tools array partway through a conversation is the likely cause of the broken cache. Claude Platform offers a way to avoid the late edit: declare the returns tool in the very first request with `defer_loading: true`, and let tool search load it inline instead of adding it to the array later.

Two limits apply. The tool search tool itself must never be deferred, and at least one tool has to stay non-deferred, or the request fails with `At least one tool must have defer_loading=false`.